# Worked example: reading a Get Federation Issuer response

In the Claude API, `GET /v1/organizations/federation_issuers/{federation_issuer_id}` answers with a `FederationIssuer` object, which stands for an external OIDC identity provider that has been registered. The call needs an `org:admin` OAuth access token, not an Admin API key. Here is the example 200 response:

```json
{
  "id": "fdis_01SDCCSbTxrXDpWc1phhtcfK",
  "archived_at": "2019-12-27T18:11:19.117Z",
  "archived_by_actor_id": "archived_by_actor_id",
  "check_jti": true,
  "created_at": "2024-10-30T23:58:27.427722Z",
  "created_by_actor_id": "created_by_actor_id",
  "issuer_url": "https://token.actions.githubusercontent.com",
  "jwks": {
    "type": "discovery",
    "ca_cert_pem": "ca_cert_pem",
    "discovery_base": "discovery_base"
  },
  "jwks_polling_disabled_at": "2019-12-27T18:11:19.117Z",
  "max_jwt_lifetime_seconds": 0,
  "name": "github-actions",
  "poll_status": {
    "consecutive_failures": 0,
    "last_fetched_at": "2019-12-27T18:11:19.117Z",
    "next_poll_at": "2019-12-27T18:11:19.117Z"
  },
  "type": "federation_issuer",
  "updated_at": "2024-10-30T23:58:27.427722Z",
  "updated_by_actor_id": "updated_by_actor_id"
}
```

Begin with `type`, whose value `"federation_issuer"` labels the object. The `id`, `name` and `issuer_url` fields then say which provider this is: an issuer called `github-actions`, with the URL `https://token.actions.githubusercontent.com`.

Two fields hold nested objects. In this example `jwks` has its own `type`, set to `"discovery"`, next to `ca_cert_pem` and `discovery_base`. The other nested object, `poll_status`, has three members: `consecutive_failures` (here `0`), `last_fetched_at` and `next_poll_at`.

Three more values sit at the top level. The example shows `check_jti` as `true`, `max_jwt_lifetime_seconds` as `0`, and `jwks_polling_disabled_at` as a timestamp.

The remaining six fields come in pairs of a timestamp and an actor ID: `created_at` with `created_by_actor_id`, `updated_at` with `updated_by_actor_id`, and `archived_at` with `archived_by_actor_id`. Several strings in the example, such as `"ca_cert_pem"` and `"created_by_actor_id"`, simply repeat their field names as placeholders.